**Q: Before I suggest it to my team, is there any figure for how widely the Claude Code Setup plugin has been installed? A colleague said close to 200,000.**

Your colleague's figure is about right. The marketplace listing for Claude Code Setup on claude.com showed 195,067 installs, a little under 200,000. That number is labeled as installs on the plugin's page, alongside a link to view the plugin's source. Claude Code Setup is the plugin that analyzes a codebase in read-only mode and recommends tailored Claude Code automations, including hooks, skills, MCP servers and subagents.